**Q: Aren't Anthropic's analytics APIs and its Compliance API basically the same data under two names?**

No, they answer different questions. The Claude Enterprise Analytics API and the Claude Code Analytics API report aggregates, namely usage and cost figures. The Claude Compliance API returns per-event records, intended for security, legal, and compliance teams.

The difference shows in a single entry from the Compliance API's Activity Feed, trimmed here:

```json
{
  "id": "activity_01DeFgHjKmNpQrStUvWxYzAb",
  "created_at": "2026-04-10T08:09:10Z",
  "actor": {
    "type": "user_actor",
    "email_address": "user@example.com"
  },
  "type": "claude_chat_created"
}
```

That record describes one action, by one actor, at one moment. A question such as "who created this chat, and when?" belongs to the Compliance API, while a question about overall usage or cost belongs to an analytics API. The two families also use different keys.